**I supplied `tls.crt` and `tls.key` to our Claude Enterprise MCP tunnel's Helm chart. The chart will rotate the certificate when it gets close to expiring, won't it?**

It won't. Supplying those files means you're on the "Your own server certificate" option, selected with `serverCertSecret: tunnel-tls` in `values.yaml`. A deployment on that option has no setup component, which is the part of the stack that can create certificates, and it has no renewal job either. Renewing the proxy's server certificate before its expiry date is your task. That is the trade-off of this option: the certificate authority's key stays out of the deployment, and in exchange you create a dedicated CA and both issue and renew the certificate.